A separate spend review for a regulated group is an addition to the regular review in a Claude Enterprise deployment. It applies when that group's spend needs separate oversight. In that case the group should get its own review and its own owners. The extra review sits on top of whichever cadence the rest of the organization runs, whether that is monthly, biweekly or weekly.